**Postmortem time. A conversation changed Claude models midway and lost reasoning. How do I decide whether our harness is at fault?**

Work out which of two findings you have. With preserved thinking on the Claude API, a harness replays earlier `thinking` blocks, and a model switch can affect them in two ways.

In the first, the conversation was routed to a model that cannot read those blocks. The API drops them, reports `model_binding_mismatch` and returns 200. That is the result of a routing decision, so report it as reasoning lost by routing.

In the second, the switch triggered a history edit. For example, the harness stripped thinking blocks, or a fallback banner stayed in `system` afterwards. That produces an ordinary prefix break, and only this second kind is a harness bug.